**I'd like Claude Code's commands to run in a VM, but I don't want to build or maintain one. Half the time I'm on a device with no dev tools installed anyway. What fits?**

Claude Code cloud sessions suit both halves of that. Choose them when you want commands to run in a virtual machine without provisioning any infrastructure, or when you hand off tasks from a device that lacks a local development environment. By default, a cloud session runs shell commands and file edits in an isolated VM managed by Anthropic.

You need a Claude subscription, plus a connected GitHub account to work in a GitHub repository. GitHub isn't needed when you launch from the CLI with `--cloud` and Claude Code bundles and uploads your local repository.